Claude prompt caching benefits two kinds of agent workloads in particular. Conversational agents see lower cost and latency in extended conversations, most of all when those conversations include long instructions or uploaded documents. Agentic tool use also performs better, in scenarios with multiple tool calls and iterative code changes, where each step typically requires a new API call. In both cases the API resumes from a cached prompt prefix.